ITPM (input tokens per minute) limits on the Claude API count only uncached input tokens by default:

| Field | Meaning | Counts toward ITPM |
| --- | --- | --- |
| `input_tokens` | Tokens after the last cache breakpoint | Yes |
| `cache_creation_input_tokens` | Tokens being written to cache | Yes |
| `cache_read_input_tokens` | Tokens read from cache | No |

The API estimates ITPM usage when each request begins, then adjusts the estimate during the request to reflect the actual number of input tokens used.